# Decision Guide: Reading the `result` of a Managed Agents Workflow Run

A workflow run in Claude Managed Agents (beta, header `managed-agents-2026-04-01`) executes a program that the agent wrote to run other agents, each on its own session thread. The run's final `workflow_run.*` event is always `workflow_run.status_ended`, and the `result` on it describes the ending.

**If `result` is `{"type": "completed"}`:** the workflow finished running, and nothing more is promised. Work on some threads may have failed, or a thread may not have been created. When correctness matters, read the events of each of the run's threads.

**If `result` is `{"type": "stopped"}`:** the agent stopped the run, or the session was archived. The event doesn't tell you which, and those two shouldn't be treated as the only causes. Label the run "stopped" without assigning a reason.

**If `result.type` is `error`:** branch on the nested `error.type`.

| `error.type` | What happened |
| --- | --- |
| `timeout_error` | The run reached its lifetime limit, which the agent can set. |
| `thread_limit_error` | The run exceeded its limit on the agents that a workflow starts. |
| `program_error` | The workflow's code failed, it broke a workflow rule other than a limit, or a thread failed or couldn't be created and the workflow let that end the run. |
| `unknown_error` | The server couldn't continue the run, or the run exceeded another of the server's limits on workflows. |

An error result has this shape:

```json
{"type": "error", "error": {"type": "timeout_error", "message": "..."}}
```

A failed thread can sit behind either `completed` or `program_error`. The workflow's handling decides which: a failure that the program handles can still lead to `completed`, while one that it lets end the run produces `program_error`.